Transcript and Events are two views of a Claude Managed Agents (beta) session in the Claude Console session viewer, open to Developers and Admins. The transcript organizes the conversation by model request, with thinking, tool calls and their inputs and results, and message text as it streams. Its events can be filtered, then copied or downloaded as JSON. Events, a tab of the Inspector side panel, lists each raw event on the current thread in server order and shows the JSON of the one you select.